**`compaction` block: two tests for returning to a thread**

A `compaction` block decides when a Claude Messages API conversation may use a message thread (beta header `message-threads-2026-08-12`) again. This applies once you dropped `thread`, while keeping the `compact_20260112` edit, because an async tool call was running at an earlier block. A later block qualifies when it has a summary and no call is running at it. Until one passes both tests, keep sending without `thread`. When one does, begin the next thread from that block alone.